A lawyer at a car rental company needs a consistent record of a customer lawsuit from the day it arrives to the day it ends, and she wants the file kept afterward. Three commands in the `litigation-legal` plugin (Anthropic's anthropics/claude-for-legal repository) cover that life cycle:

```
/litigation-legal:matter-intake
/litigation-legal:matter-update [slug]
/litigation-legal:matter-close [slug]
```

The first runs uniform intake, writing a `matters/[slug]/` folder and appending to `_log.yaml`, the plugin's log of matters; `[slug]` is the matter's short name. When something happens in the case, the second appends a dated event to the matter's history and refreshes the log's `last_updated` field. Once the suit is over, the third archives the matter out of the active portfolio. A closed matter is retained, not deleted.